Beta is the status of offering Enterprise Frontier Safeguards (EFS) to customers on each of these five platforms:

- Claude API
- Claude Platform on AWS
- Amazon Bedrock (bedrock-runtime)
- Claude Models on Google Cloud (Anthropic managed)
- Claude Models on Google Cloud (Google managed)

EFS keeps customers' safety data in a bucket that the company or the customer holds. The offering is available under the company's agreement with Anthropic, for example the Commercial Terms of Service and the Service Specific Terms.